**Two ceilings that a growing session can hit**

As a session on a self-hosted Claude Managed Agents server gets very long or large, it can run into either of two byte limits, and both can end it for good. One applies when a thread's events are read into server memory, and the other applies to the messages packed into one model call. An operator who overrides either default should stay at 1 MiB or above. The first limit is `limits.max_event_read_bytes`, and the second is `limits.max_model_request_bytes`.